To shrink requests, the maker of a school-administration assistant moved tool schemas into a database. His own lookup function returns names like `enroll_student` to Claude, and he plans to send only that lookup function in each request.

Custom tool search on the Claude API needs more than the name. A custom search tool returns `tool_reference` blocks, which point to tools by name, and every tool referenced must have a corresponding definition in the top-level `tools` parameter, normally with `defer_loading: true`:

```json
{
  "name": "enroll_student",
  "description": "Enroll a student in a class",
  "input_schema": { "type": "object" },
  "defer_loading": true
}
```

The flag controls what enters Claude's context window, not what the request carries. The definition stays out of context until it is discovered, and the API then uses it to expand the reference. A reference without a definition causes a 400 error.